**Q: There's a job I hand to Claude over and over, and I'm tired of remembering to kick it off each time. Can Claude Cowork put something like that on a schedule?**

Yes. Claude Cowork lets you schedule recurring tasks, which fits a job that you hand to Claude repeatedly. A recurring task is one that comes around again, and scheduling it in Cowork is the feature to reach for here. Cowork is the place to collaborate with Claude on shared workspaces and long-running tasks. If you end up with many tasks to keep track of, it also lets you organize them with projects.